**What `message(Class<T>)` returns on `MessageAccumulator`**

`message(Class<T>)` is the conversion call on `MessageAccumulator`, the Claude Java SDK class that collects a streamed response. Called after accumulation is complete, it changes the accumulated `Message` into a `StructuredMessage`. The `StructuredMessage` deserializes the structured outputs JSON (JSON that follows the requested schema) into the class that you pass, and does so automatically. For the class below, the argument is `BookList.class`.

```java
static class BookList {
    public List<String> books;
}
```